`state.approved_change_ids` holds the approval mark for staged changes in the merchant agent of Anthropic's `commerce-agents` repository, and host code is what writes it. Here `state` is the session's `MerchantSessionState`, and every merchant write stays staged until a person approves it. This approval gate lives in the `merchant_agent` and `commerce_common` packages along with the other gates, which are fencing, provenance, guardrails and memory validation. The file `docs/safety.md` lists them.